To get an organization's Enterprise Admin Console settings into Claude Code, a developer signs in separately on every computer they work on. The browser part consists of choosing the organization, clicking Authorize, and copying a code back to the terminal when one appears. Once signed in, the developer closes all open Claude Code sessions before starting a new one. The two terminal commands, in order, are the one that begins the sign-in and the one that starts Claude Code afterward:

```text
claude auth login
claude
```